**Q: I'm writing friendlier error handling for our internal Claude API gateway. For "does not support tool types" failures, can I tell developers what to send instead, or only that it broke?**

You can tell them. The 400 `invalid_request_error` includes the tool types that the model accepts, listed after `Did you mean one of`, so pass that portion of the message through to your developers.

Don't label the failure as a computer use problem, though. The Claude API returns this same message for any Anthropic-defined tool type that the model doesn't support. The computer use case is one example: sending `computer_20251124` to Claude Opus 5.5 on the Claude API yields a message starting with:

```text
'claude-opus-5-5' does not support tool types: computer_20251124.
```